Did it go or not? A developer at a piano-tuition platform retried a workspace removal, and the final attempt ended in a 5xx error. The workspace is a project in the new projects experience in the company's Claude Enterprise organization.

When the last Delete project call on the Compliance API did not return 200, the check to run is Get project details. The key matters: it must hold the read scope, `read:compliance_user_data`, and it must cover the project's organization. The delete scope, `delete:compliance_user_data`, is granted separately when a Compliance Access Key is created, so the developer should confirm which scopes the checking key has.

A returned project is not deleted yet. A 404 usually means it is gone, provided a read such as List projects returned it just before the delete. A 403 or any other 404 leaves the question open.